An event-planning assistant sold to conference organizers reaches Claude through Amazon Bedrock, Vertex AI and Microsoft Foundry. Its developer wants each organizer's requests attributed to that organizer, searches all three clouds for a way to register customers, and finds none.

The feature is user profiles, and none of those platforms has the `/v1/user_profiles` endpoints. Their requests can still carry a profile ID once two steps are done:

1. Create the profiles in a Claude API organization. For Bedrock and Vertex AI, an organization on Claude Platform on AWS also works.
2. Link the AWS account, Google Cloud project or organization holding the Foundry resource to it before sending any ID.

On Foundry this covers only deployments hosted on Anthropic. On Bedrock only certain models and endpoints take the ID. On Bedrock and Vertex AI, a successful response doesn't confirm that the ID matches a profile.